**Questions and answers: custom retries, Resumable Messages and Managed Agents after a Claude refusal**

*When should I write my own retry for a refused request?*
A refusal is a Claude response that a safety classifier declined, and a retry sends the request to another model. Build the retry yourself when your app needs custom logic. You take on the coding, and you redeem fallback credit, which spares you the cost of a second cache write.

*What changes if Resumable Messages is turned on?*
The block that the refusal interrupted is omitted from `content`. The refusal can also return a token for resuming on another model. That token takes the place of the fallback credit token, so retry code written around fallback credit has to account for the substitution.

*How does a refusal appear in Managed Agents?*
The agent's turn ends and the session goes idle. Look at the idle event: a `stop_reason` or a `stop_details` whose type is `refusal` means that the turn was refused. Either field is enough.

*Which models do refusals and fallback cover?*
The Fable models are `claude-fable-5-2`, `claude-fable-5-1` and `claude-fable-5`. The Mythos models are `claude-mythos-5-2`, `claude-mythos-5-1` and `claude-mythos-5`. The Opus models are `claude-opus-5-6`, `claude-opus-5-5` and `claude-opus-5`. The list also includes `claude-sonnet-5-6`, `claude-sonnet-5-5` and `claude-haiku-5-5`.

*Which platforms support them?*
Microsoft Foundry, Claude Models on Google Cloud (Anthropic managed and Google managed), Claude Platform on AWS, Amazon Bedrock including bedrock-runtime, and the Claude API all have stable support. Server-side fallback and client-side fallback, the two alternatives to writing your own retry, are in beta.